# Troubleshooting: No "Keep your personal account separate" Checkbox in the Claude Team Upgrade

**Symptom.** You signed in to the Claude Free, Pro or Max account on your work email, visited claude.ai/upgrade, and began the steps to create your Team. The checkbox "Keep your personal account separate" isn't shown.

**What it means.** The checkbox accompanies the in-place upgrade, which converts your existing organization to Team and keeps its organization ID. Without the checkbox, the upgrade creates a separate Team plan with a new organization ID.

**Cases where this applies:**

- The subscription was purchased via the Apple App Store.
- The plan is paused.
- The plan uses an unsupported currency.

**If you subscribed through the Apple App Store.** Apple doesn't allow third parties to cancel App Store subscriptions, so people who signed up for Pro or Max there upgrade to a new, separate Team organization by default. You have two options:

1. Continue, and accept the separate Team organization.
2. Stop, cancel your iOS subscription, and wait for the billing period to end. After that you can upgrade in place. Cancelling alone isn't enough, because the billing period also has to end.

**If you subscribed through the Google Play Store.** The app store isn't the cause. Subscriptions purchased through Google Play are eligible for the in-place upgrade, so check instead whether your plan is paused or uses an unsupported currency.